**Q: Moving our agent from the Claude API to Microsoft Foundry next quarter. Do we lose multi-tool responses?**

You keep them. Parallel tool use, where Claude returns several `tool_use` blocks (tool requests) in a single response, is stable on Microsoft Foundry as well as on the Claude API. The same stable status applies on the other supported platforms:

- Amazon Bedrock
- Amazon Bedrock (bedrock-runtime)
- Claude Platform on AWS
- Claude Models on Google Cloud (Anthropic managed)
- Claude Models on Google Cloud (Google managed)

Your handling code should continue to expect more than one call per turn and to answer with one `tool_result` per call, all in the next user message and ahead of any text content.